Planning a scheduled job to test all five of her company's buckets, the developer of a construction-estimate helper first wants to know which of them Anthropic already tests, and when.

With customer-owned storage for Enterprise Frontier Safeguards (EFS), a beta feature of Claude Platform, Anthropic checks buckets at two points. One check happens before a workspace first uses a bucket. The other runs once a day and covers two groups: buckets that a workspace uses, and buckets that show as **Draining** (no workspace uses them now, but one did).

The daily check has limits that her plan should account for. It can pass while the bucket's IAM roles for Transcripts and Safety Cases are failing, so a pass doesn't vouch for those roles. It can also be inconclusive, which leaves the status and the last-checked time unchanged even if the bucket has stopped working.